# Exercise with solution: a quote panel and a fetch counter in Python

**Task.** A museum guide app calls the Claude Messages API with web fetch, the tool that retrieves URLs, and has set `"citations": {"enabled": true}` on it. Given the response JSON parsed into a Python dictionary, list the quoted passages and report how many fetches ran.

**Solution.**

```python
def summarize(message):
    for block in message["content"]:
        if block["type"] != "text":
            continue
        for c in block.get("citations") or []:
            if c["type"] == "char_location":
                print(c["document_title"], c["start_char_index"],
                      c["end_char_index"], c["cited_text"])
    usage = message["usage"]
    print(usage["input_tokens"], usage["output_tokens"],
          usage["server_tool_use"]["web_fetch_requests"])
    print(message["stop_reason"])
```

**How the citation loop works.** Citations are attached to text blocks in Claude's answer, and some text blocks have none. A `char_location` entry identifies a fetched text document by `document_index` and `document_title`, then bounds the passage with character positions, for example `start_char_index` 1234 and `end_char_index` 1456 in document 0, titled "Article Title".

**How the counter works.** The `usage` object places `server_tool_use` beside the token counts, and the function assumes a response that used web fetch. For a sample response with one fetch, 25039 input tokens and 931 output tokens, the last two lines print `25039 931 1` and `end_turn`, the stop reason after the completed analysis.

**Why the panel matters.** Visitors see Claude's answer exactly as the API returned it, and output shown directly to end users should carry citations to the original source. If curators later rewrite answers or blend them with exhibit text before display, the museum should decide how to show citations in consultation with its legal team.